A `401` or `403` response makes Claude Code regenerate its command-produced HTTP headers, and the failed request is resent one time provided the fresh headers differ from the old ones. Regeneration also happens when the cached headers pass five minutes of age, an interval you can change with the environment variable `CLAUDE_CODE_CUSTOM_HEADERS_HELPER_TTL_MS`. The third trigger is a JSON Web Token (JWT) in the headers that is within 30 seconds of expiry, as long as it had over 30 seconds remaining when printed. All three rerun the `customHeadersHelper` command, supported from v2.1.341.